**`CLAUDE_CODE_MAX_SUBAGENT_SPAWN_DEPTH`**

`CLAUDE_CODE_MAX_SUBAGENT_SPAWN_DEPTH` controls how deeply subagents in Claude Code can nest, meaning how far a subagent may spawn subagents of its own. In version 2.1.217, subagents stopped spawning nested subagents by default, and setting this variable was the way to allow deeper nesting. Version 2.1.219 raised the default depth from 1 to 3. From that release on, nesting is disabled with this value:

```
CLAUDE_CODE_MAX_SUBAGENT_SPAWN_DEPTH=1
```